**Git works in a terminal but fails in Claude Desktop on 3P**

A user can reach the plugin marketplace repository from a terminal, yet Claude Desktop on 3P fails to load the same git marketplace. The explanation can be where the git settings are stored. The app's clone uses git's system-level configuration and ignores anything written with `git config --global`, so settings the clone depends on belong in the system-level file. Looking up a `"userGit"` credential, the one from the user's git credential helper, is a separate step that reads both levels.